**How `claude mcp add --web` sends you to claude.ai**

`claude mcp add --web`, which adds a remote MCP server to a claude.ai account as a connector, usually opens claude.ai in your browser so you can finish there. It also prints a link, which you visit yourself if no browser opens, as happens over SSH. Work in the same claude.ai account and organization that Claude Code is signed in to; the command prints both when it has them. It is available with a claude.ai login from Claude Code v2.1.330 (Pro, Max, Ultra) or v2.1.332 (Team, Enterprise).